**Identifying an error that has no code**

Structured fields can't single out the Claude API failure raised when content before a thinking block has changed, on `claude-haiku-5-5` or any other model with preserved thinking. Its type, `invalid_request_error`, is shared by all 400 responses, and `error.details.error_code` is absent. Comparing error text is normally discouraged, yet here a handler has to do it. Since the surrounding wording may be revised, including the part naming what changed, search the error's `message` field for just the phrase "The block is bound to a different conversation".